A QA engineer on WSL2 has closed every Claude Code session that could write to her project and waited for their commands to end. `claude doctor` had named three empty read-only files and counted several more. She wants all of them gone.

These are sandbox mask files, 0-byte read-only placeholders at paths the Claude Code sandbox denies writes to. The warning appears on Linux and WSL2 with sandboxing enabled and filesystem isolation on. Since no session or leftover command is using them, she deletes each one in her shell:

```bash
rm /home/you/project/.claude/settings.local.json
```

If `rm` asks about a write-protected file, she confirms. The warning names at most three files and counts the rest, so after deleting she runs `claude doctor` again in the folder where she saw the warning. That run lists the next ones.